Tomás leads engineering for a delivery-tracking app, and his developers now hand much of their work to coding agents. He wonders whether those agents can also look after the automated tests, or whether testing must stay a separate job done only by people.

The mabl plugin in the Claude marketplace addresses both groups. It is the MCP server for mabl, a test automation harness, and it offers mabl's functions as named tools. According to its listing, the server enables users and their coding agents to author, coordinate, execute, and maintain automated end-to-end test suites. The listing adds two further abilities, analyzing failures and generating custom reporting, and states that all evidence is retained for auditability.

For Tomás, the listing's claim covers the agents as well as his developers. The plugin is added through "Add to Claude" at https://claude.com/marketplace/plugins/mabl.